**Authenticating software that anyone can download**

A server is controlled by its operator, while an iOS or macOS app runs on devices that belong to the public. App Attest is the Claude API authentication method for the second case. The app calls Claude directly from the device, ships no API key, and needs no proxy run by the developer. Charges go to the developer's workspace. The method is available only for requests to the Claude API at `api.anthropic.com`, and apps reach it through the Claude for Foundation Models Swift package, a beta that requires the OS 27 betas.

In place of a stored key, each installation supplies proof that it is a genuine, unmodified build of the registered app. The exchange happens when the app first uses Claude on a device. The app asks Anthropic for a challenge, attests the device through Apple's `DCAppAttestService`, and swaps the verified attestation for a short-lived access token.

That token is narrow. It is scoped to the workspace, expires after 1 hour, and allows sending messages and counting tokens, nothing else. It says which app is calling but not who is holding the device, so logic that depends on the individual user has to live in the app.

Open distribution also sets a limit on models. Because anyone can install the app, it cannot use relaxed safeguards or models that need special access, such as Claude Mythos models. An organization that has such access through the Cyber Verification Program or a similar program does not pass it on to the app. Every Claude model that is available to all customers remains callable.